`YUVRawDataI420` is a class in the Zoom Windows SDK whose full definition is in `zoom_sdk_raw_data_def.h`. The header `rawdata/rawdata_renderer_interface.h` carries only a forward declaration, meaning it names the class without defining it:

```cpp
class YUVRawDataI420;  // Forward declaration only!
```

The Windows build-errors guide in the Zoom plugin for Claude gives this as the root cause of two compiler messages, "use of undefined type 'YUVRawDataI420'" and "incomplete type is not allowed".